**Q: Does it matter what kind of bucket we connect when we offer EFS to customers? What gets delivered to it?**

It matters. For offering Enterprise Frontier Safeguards (EFS) on Claude Platform, use a bucket that can receive Transcripts and Safety Cases. Transcripts are readable copies of prompts and responses. Without a bucket able to receive both, your company gets no Safety Cases for requests that carry a user profile ID. This applies when you connect your own bucket; a company whose customers all hold their own key and bucket skips that step of the setup.